An insurance-quoting startup has finished moving Claude's Slack configuration into scripts that call the Claude Tag API (beta, Claude Enterprise organizations only). The last item on the developer's rollout checklist is to stop colleagues from editing those settings by hand, and she needs to tell someone exactly where to click.

The setting she wants is Claude Tag read-only mode, which makes claude.ai and Slack refuse most manual changes to Claude Tag. Turning it on is a job for an organization owner. Her request to the owner should give these steps:

1. In claude.ai, open Claude Tag's **Slack** page and select the **Advanced** tab: https://claude.ai/admin-settings/claude-tag/channels/slack?scopeTab=advanced
2. Turn on **API / Terraform read-only mode**.

The label mentions the API and Terraform, but the mode restricts people, so her scripts will continue to work.